The client count for a Claude Enterprise MCP tunnel goes up by one for every pod or host that runs the tunnel stack, and each of these is a tunnel client. The maximum is 4 at a time. Past 4, a client may connect at first and then be refused at a later reconnection. Keep the total across all clusters and hosts at three or fewer, because a change can add a client.